**Decision guide: configuring analysis in the commerce-agents merchant agent**

The merchant agent in the anthropics/commerce-agents repository has an optional analysis delegate, a helper with its own set of tools for running analyses. Four decisions shape it.

**Do you need it?** `enable_analysis` is off by default. Switching it on registers `run_analysis`, a `DelegateExtension` that `build_analysis_delegate` constructs in `merchant_agent_runtime/analysis.py`. The delegate gets a submit tool, a progress tool and the `ANALYSIS_READ_TOOLS`. It has no staging tool, and staging tools are how the agent proposes writes. Its result goes into `seen_analyses` and renders as a metrics card of its own. A recorded analysis is also one of the four places from which `present_metrics` may join a figure, next to the snapshot, a queried series and a campaign.

**Should it query with SQL?** If the backend implements `MerchantBackend.execute_analysis_query`, the delegate also receives a query tool, and `analysis_sql_only` then leaves the per-series reads off. Before the backend runs a statement, `check_analysis_sql` refuses anything that is not one SELECT without comments. The read-only role and merchant scoping remain the backend's job.

**Should it use code execution?** `analysis_use_code_execution` mounts the hosted sandbox. It works on the Anthropic API only, which includes a Foundry deployment hosted on Anthropic. The query method works everywhere. On the Agent SDK, the same contract takes the form of a subagent holding exactly the read tools, built by `build_analysis_agent` in `merchant_agent_sdk/agent.py`.

**What bounds apply?**

| Scope | Settings |
|---|---|
| Each query | `analysis_query_timeout_s`, `cap_analysis_table` (`max_analysis_rows`, `max_analysis_table_chars`) |
| The run | `analysis_timeout_s`, `max_analysis_iterations`, `max_delegate_calls_per_turn` |